"Change anything you like, just get the score up," says the owner of a children's bedtime-story app. She forgets that the prompt's paragraph about a gentle, unhurried voice is what parents come back for, and her eval does not grade it.

In `/claude-api hillclimb`, the workflow that iteratively edits a Claude app and re-runs its eval, "whatever moves the target" is an acceptable scope. The workflow still asks a second question: which parts of the prompt or code should be left alone even if changing them might help? There is almost always something, such as a compliance disclaimer, a tone requirement, or a tool that is contractually required.

She answers by naming the voice paragraph. That off-limits list is recorded and treated as a hard constraint, so no round edits the paragraph, however promising a rewrite looks.